**Two webhooks arrive a second apart. Do the sessions queue up or overlap?**

*And if they overlap, can they see each other's files? This is for Claude Managed Agents on a self-hosted sandbox, using the sample webhook handler.*

They overlap. Anthropic's sample handler runs work items from separate webhook deliveries at the same time, and every claimed item runs in a single process. Those sessions therefore share one filesystem, including the `/workspace` working directory and `/mnt/memory`.

Pay particular attention if several sessions attach the same memory store, because they need isolating from each other in this setup. For stronger isolation, choose the sandbox-per-session pattern, where a poller launches a fresh sandbox for each claimed session. It suits cases that call for a fresh filesystem, resource limits, or per-session network controls. Prebuilt self-hosted workers are in beta.